**Seeing one skill's daily activity on each surface**

To describe how a single skill was active on a given day, the Claude API's beta Analytics API uses a separate object for each surface:

- Office Agent activity, broken out by Office product, is in `BetaAnalyticsSkillOfficeMetrics`.
- Cowork activity is in `BetaAnalyticsSkillCoworkMetrics`.
- Claude Code activity is in `BetaAnalyticsSkillClaudeCodeMetrics`.
- Claude.ai activity is in `BetaAnalyticsSkillChatMetrics`.